A graduate student writing a thesis has a to-do list of chapter revisions, data cleanup and committee paperwork. She would like to add and drop items, find old ones, see which are slipping, and keep track of when she works on them, all without leaving Claude.

Reclaim.ai, listed in the Claude marketplace as advanced scheduling for personal and work calendars, offers eight tools whose names concern tasks. Three carry the Reclaim name: `create_reclaim_task`, `delete_reclaim_task` and `search_reclaim_tasks`. Two more are `get_at_risk_tasks` and `get_suggested_tasks`. The remaining three are `start_task`, `stop_task` and `log_task`. The listing presents Reclaim.ai as a way to plan, protect and optimize a schedule, including blocking out time to get work done, which is where her thesis tasks would fit.